**Question:** Writing a runbook. What are the steps to create an Enterprise Admin API key for a Claude Enterprise organization?

**Answer:** The work happens in claude.ai, as a primary owner or organization owner:

1. List every scope that the program needs, because you can't add one later.
2. Sign in and open the API settings page at https://claude.ai/admin-settings/api-access (**API** under **Organization settings**).
3. In the **Keys** section, click **Create key**.
4. Name the key and select its scopes.
5. Click **Create**. If the key includes the `delete:compliance_user_data` scope, click **Confirm and create key** as well.
6. Copy the secret into your secrets manager, since it appears in full only once.

Note in the runbook that an organization owner can select only Compliance API scopes, and that the resulting key works for that one organization.